**Q: On Claude Code v2.1.310, and `/config` has no Idle compaction row. Bug?**

Probably not. The **Idle compaction** row, which controls summarizing long conversations you've stepped away from, needs v2.1.302 or later, so your version supports it. Check two causes:

1. **Another source sets `idleCompaction`.** A value in managed settings, the `--settings` flag, or a project or local settings file overrides your user settings. Change the key in that source instead.
2. **Feature flags are unavailable.** On versions before v2.1.314, which includes yours, idle compaction doesn't run where Claude Code can't fetch feature flags from Anthropic. In that case there is nothing to turn off.